A company that builds a product on Claude may want its customers' safety data kept in a bucket held by the company or by each customer. Enterprise Frontier Safeguards (EFS) for customer traffic, a beta feature, provides that arrangement. When such a company asks which API its customers' requests can use with EFS, there is one listed answer across the Claude API, Amazon Bedrock (bedrock-runtime), Claude Platform on AWS and both Google Cloud offerings: the Messages API.